**Why images and links are missing from tool output**

Images and links returned by a tool do not appear in a chat retrieved through the Claude Compliance API's Get chat messages endpoint, because tool output there is limited to text. Files generated through tool use are handled differently: they are listed under `generated_files` on the message. The text output sits in `content`, a reported failure sets `is_error` to true, and `tool_use_id` points back to the originating call. The block with these fields has the type `tool_result`.